**Q: Weird one: on Linux, when Claude Code runs `git` in my dotfiles repo, it lists some tracked files as deleted. They're definitely still on disk. Should I worry?**

Be careful before committing. Claude Code's Bash sandbox hides certain folders, such as credential folders, from sandboxed commands by default. On Linux and WSL2, if a Git repository tracks files in one of those hidden folders, sandboxed `git` shows them as deleted even though they still exist on your computer.

The risk is `git commit -a`. Run inside the sandbox, that command can commit the apparent deletion to your repository's history. Avoid having Claude run it sandboxed in a repository that tracks files in a hidden folder.